The compaction `trigger`, the input-token threshold at which the Claude Messages API summarizes older context under the `compact-2026-01-12` beta, is checked at the start of each sampling iteration when server tools such as web search are in use. A single request might therefore be compacted multiple times. How often depends on the threshold you set and on how much output is generated.